Priya builds a web front end that runs `claude -p` as a subprocess. Whenever Claude Code wants to act, her app pauses it and asks a person first. One response contained three tool calls, she paused all three, and only one came back waiting.

That is how deferral works. Her pause is a `PreToolUse` hook, a handler that runs before a tool call, returning `permissionDecision: "defer"`. When the hook defers several calls from one response, at most one stays pending. It is the first call the hook deferred, and the result's `deferred_tool_use` field names it. Claude Code refuses the other deferred calls and tells Claude to make them again, and the hook runs again on each repeated call. Priya's app therefore handles one pending call at a time.

Before v2.1.349, Claude Code kept one deferred call and didn't run the others.